**Does Python's `match` statement work well for sorting out Claude's tool-streaming events?**

It does, with guarded cases. Using the Anthropic Python SDK, match on `event.type` and store accumulated strings in a `dict[int, str]` keyed by `event.index`:

```python
import json
import anthropic

client = anthropic.Anthropic()
tool_inputs: dict[int, str] = {}

with client.messages.stream(
    model="claude-opus-5-6",
    max_tokens=1024,
    tools=[{
        "name": "get_weather",
        "description": "Get current weather for a city",
        "eager_input_streaming": True,
        "input_schema": {
            "type": "object",
            "properties": {"city": {"type": "string"}},
            "required": ["city"],
        },
    }],
    messages=[{"role": "user", "content": "Weather in Lisbon?"}],
) as stream:
    for event in stream:
        match event.type:
            case "content_block_start" if event.content_block.type == "tool_use":
                tool_inputs[event.index] = ""
            case "content_block_delta" if event.delta.type == "input_json_delta":
                tool_inputs[event.index] += event.delta.partial_json
            case "content_block_stop" if event.index in tool_inputs:
                raw_input = tool_inputs[event.index]
                try:
                    parsed = json.loads(raw_input)
                except json.JSONDecodeError:
                    print(f"Invalid tool input: {raw_input}")
                else:
                    print(f"Tool input: {parsed}")
```

The guards limit each case to tool calls and their input fragments. The `try` is needed because `eager_input_streaming` turns on fine-grained tool streaming, which sends input without validation, so the string might not be valid JSON.